**`BetaManagedAgentsBedrockMemoryVersion`**

`BetaManagedAgentsBedrockMemoryVersion` is the object returned by Redact a Memory Version, a beta endpoint of the Claude API on Amazon Bedrock called as `POST /anthropic/v1/memory_stores/{memory_store_id}/memory_versions/{memory_version_id}/redact`. The object represents one entry in a memory's history on Amazon Bedrock. It records a single change to that memory together with who made the change.